Six months from now, the developer of a board-game rules assistant wants to compare old Claude request traces against new ones. She assumes there is a setting somewhere in the Claude Console for how long those traces stay around and which teammates can open them.

With OpenTelemetry export, those questions belong to the monitoring provider. When an organization adds a destination, Anthropic sends traces of Claude Platform activity in that organization to the third-party provider's OTLP/HTTP endpoint named in the destination, in accordance with the organization's provider terms and access controls. After delivery the data sits with the chosen service, outside Anthropic, and that service's retention and access controls govern it.

So she should check her observability platform's retention period to see whether six months of history will be kept, and manage teammate access there.